Rafael builds scheduling tools for a chain of gyms. His first app inside the Zoom client has two open questions: which call comes first, and how users can grant access without being bounced out to a browser.

Two methods of the Zoom Apps SDK (`@zoom/appssdk`) answer them, according to the zoom-apps-sdk skill in the partner-built Zoom plugin for Claude. `config()` initializes the SDK and requests capabilities, the APIs the app will use, and it must run before any other SDK method. `authorize()` triggers In-Client OAuth, an authorization flow with no browser redirect.

```javascript
import zoomSdk from '@zoom/appssdk';

await zoomSdk.config({
  capabilities: ['authorize', 'onAuthorized'],
  version: '0.16'
});

const { codeChallenge, state } = await fetch('/api/auth/challenge').then(r => r.json());
await zoomSdk.authorize({ codeChallenge, state });
```

The code challenge and state come from Rafael's backend. The result arrives through the `onAuthorized` event, whose `code` and `state` he sends to the backend for token exchange.